In Claude Academy's "AI Fluency: Framework & Foundations" course, the examples feature Claude, Anthropic's AI assistant. Learners are not required to use Claude, however. They may work with any language model or AI chatbot they prefer, because the principles and skills that the course explores apply across different AI systems.